"Active" describes a certificate authority (CA) on a Claude Enterprise MCP tunnel that passes three tests: it was added to the tunnel, it hasn't been revoked, and it hasn't expired. The term matters when you issue the server certificate yourself, because the issuer of that certificate must be an active CA. The signature must also be direct, coming from the active CA itself.